**Case sorting exercise: could this break arrive in a minor release of `Anthropic`?**

The Anthropic C# SDK (NuGet package `Anthropic`) is the library that .NET applications use to call the Claude API. It generally observes SemVer, the convention that reserves major version numbers for backward-incompatible changes, but certain incompatible changes may be released as minor versions. The three cases below are hypothetical. Each one is sorted by the SDK's policy.

**Case A.** A documented method that most applications call changes in a way that breaks them. The method is no internal, and the impact is wide, so no exception covers it. The usual SemVer signal applies, and the change belongs in a major version.

**Case B.** A type marked `public` exists only to support the library's own workings and was never documented for outside use. It gets reshaped. The SDK may publish this in a minor version. An application that had reached into that type bears the risk: being able to compile against an internal doesn't protect the code from an incompatible change on the next minor upgrade.

**Case C.** A change is incompatible in the strict sense, but in practice it isn't expected to affect the vast majority of users. Anticipated real-world impact counts as a test of its own, so this change may also be numbered as a minor release. A team in the small affected group could see a break even though the major number stayed the same.

Cases B and C are the reason that the SDK's adherence to SemVer is described as general: in both, an incompatible change may reach users without a major bump.